`memory/people/`, `memory/projects/` and `memory/context/` are three subdirectories of deep memory in the memory-management skill of Anthropic's productivity plugin (repository anthropics/knowledge-work-plugins). Deep memory is the `memory/` directory that holds the full workplace knowledge base. The skill describes these three folders as providing "Rich detail when needed for execution", and says they hold full profiles, history and context.